403 `permission_error` responses are what to monitor in your applications after turning on an IP allowlist (beta) for a Claude Platform or Claude Enterprise organization. Extend the watch to jobs that run only daily or weekly. If a response points to an address you missed, add it to the list. Claude Enterprise organizations should also ask users on each network to confirm that they can still open Claude.